**Server-side compaction and files**

Server-side compaction in the Claude API (beta, header `compact-2026-09-04`) replaces older messages with a summary that is plain text. As a result, images and documents in the old messages don't carry over. When a later request needs a file from before the summary, the agent has to send that file again. For example, if Claude must read a chart in a PDF that was included early in the task, the PDF goes into the new request.